By Friday a freelance web developer has a long list of finished sessions in `claude agents` and wants to clear a whole group at once. She hesitates, because one of them may hold edits she never committed or a local settings file that git ignores. Her habit was to inspect each one first.

In `claude agents`, pressing ctrl+x on a section and then pressing it again removes the sessions in it. Claude Code 2.1.359, released January 5, 2027, improved the step between the two presses: after the first ctrl+x, it says which sessions would lose uncommitted changes or git-ignored files. She can read those names and save what she needs before the second press. In the same release, the confirmation for removing a session began saying when that session's conversation is kept.